The `env -u` prefix removes a variable from the environment of one command, which lets the Anthropic CLI (`ant`) use a saved login profile even when the shell exports a Claude API credential. An exported `ANTHROPIC_API_KEY` or `ANTHROPIC_AUTH_TOKEN` takes precedence over profiles (from `ant` 2.17.0, over all except one passed with `--profile`), so the remedy is to unset it. This form drops both variables for a single call:

```sh
env -u ANTHROPIC_API_KEY -u ANTHROPIC_AUTH_TOKEN ant models list
```